A specialty coatings manufacturer blends ingredients and steps that are each publicly known, and a departing chemist has joined a rival. The owner fears he has nothing to protect because no single piece was hidden.

The trade secret mode of the infringement-triage skill, in the ip-legal plugin of Anthropic's claude-for-legal repository, asks "Was it a secret?" and has Claude flag three points. The first is whether the information is not generally known to the public or to others in the industry who can obtain economic value from disclosure. The second is whether it has independent economic value, actual or potential, derived from not being generally known.

The third speaks to his worry: the skill notes that a combination of public elements can be a trade secret, citing *Altavion v. Konica Minolta* and the Restatement view. Whether his blend qualifies is left to an attorney.